Olu's Python agent pulls bus timetables from a city endpoint that sometimes answers 503, sometimes drops the connection, and occasionally sends broken JSON. He wants Claude told clearly about each failure.

A Claude Agent SDK custom tool, defined with the `@tool` decorator, can cover these cases with two checks. A status other than 200 returns an error result built from the response. A surrounding `try/except` catches network errors and invalid JSON. Both paths set `"is_error": True`, which marks the call as failed, so Claude reads a description instead of a bare exception string.

```python
import json
import httpx
from claude_agent_sdk import tool


@tool("fetch_data", "Fetch data from an API", {"endpoint": str})
async def fetch_data(args):
    try:
        async with httpx.AsyncClient() as client:
            response = await client.get(args["endpoint"])
            if response.status_code != 200:
                return {
                    "content": [
                        {
                            "type": "text",
                            "text": f"API error: {response.status_code} {response.reason_phrase}",
                        }
                    ],
                    "is_error": True,
                }
            data = response.json()
            return {"content": [{"type": "text", "text": json.dumps(data, indent=2)}]}
    except Exception as e:
        return {
            "content": [{"type": "text", "text": f"Failed to fetch data: {str(e)}"}],
            "is_error": True,
        }
```